**Leave the odd dimensions alone after resizing**

After you scale a screenshot for a Claude model, one side may not divide evenly by 28, as with the height of a 1456×819 image. Adding blank rows to round it out is unnecessary, and you should not do it. Send the resized file to the Claude API directly. Claude fills out the bottom and right edges itself, and the top-left origin of the returned coordinates stays where it was. This automatic step is called padding.